A developer who wants Claude to reach an external API or call a function in an application needs the Claude Platform feature named tool use. The same feature is known as function calling, and the two terms mean one thing. It covers functions the developer writes, such as a `get_weather` lookup, as well as functions supplied by Anthropic, such as `web_search`.